**Q: Once Claude finishes the `model-check` review in the Claude Cookbooks repo, where do I actually see the results?**

They appear as a comment on the pull request. The `model-check` command in anthropics/claude-cookbooks, which validates Claude model usage in changed files against the current public models, closes with two instructions. Claude should provide clear, actionable feedback on any issues found, and it should post the findings with this GitHub CLI command:

```bash
gh pr comment $PR_NUMBER --body "your findings"
```

`$PR_NUMBER` stands for the pull request's number, and the `--body` text carries the findings. The posting instruction is marked IMPORTANT, and the command's allowed tools include `Bash(gh pr comment:*)`, the pattern that covers this call.